**Where's the field saying whether a security posture control is automatic or manual? I can't find it in the Compliance API response.**

There isn't one. Nothing in the security posture response names a control's kind, whether automatic, manual or information-only. Many statuses imply it: `exceeds_baseline` occurs only on automatic controls, for example, and `attested_completed` only on manual ones.

The status `failed` occurs on both automatic and manual controls, and there `current_value` settles the question. A `failed` control whose `current_value` is `null` is a manual control. In Python:

```python
def is_failed_manual(control):
    return control["status"] == "failed" and control["current_value"] is None
```

Keep the status condition in the test, since `current_value` can also be `null` elsewhere when no value was read.